Developers who want to build an equity research desk on Claude Managed Agents, one that reads SEC filings and runs behind a web console they host themselves, can work through a hands-on workshop in the anthropics/cwc-workshops repository on GitHub. Anthropic calls it the Research Desk, and it relies on the Python package `edgartools` to read the filings. The code is a workshop sample only: nobody maintains it, and contributions are not accepted.